**The Deprecation of `plain-language-letters` in Claude for Law School Clinics**

Anthropic's claude-for-legal GitHub repository contains a plugin in its `legal-clinic` directory called Claude for Law School Clinics. It is built for clinics where law students, supervised by clinical professors, provide free legal services to people who can't afford representation. The plugin's workflows are organized as skills, each described in a SKILL.md file.

One of those skills, `plain-language-letters`, is deprecated. During the plugin's v2 rebuild it was split into two more focused skills. Its file remains in the repository only as a redirect for migration, and it carries the setting `user-invocable: false`.

The split divided client writing by kind of message. Routine correspondence went to the skill in `skills/client-letter/`. That category covers appointment confirmations, document requests and brief "we filed it" updates, and the command takes the form `/client-letter [type]`.

Substantive client status updates went to a different place: the skill in `skills/status/`, running in its client-facing mode. The command for that mode is `/status client`.

A student who comes across the name `plain-language-letters` therefore has two possible destinations, `/client-letter` for routine letters and `/status client` for substantive updates. The deprecated file does not hold the working instructions for either one. The full workflows are in the respective SKILL.md files of the two replacement skills.